**How to hold a Claude Code marketplace at a reviewed commit**

A Claude Code plugin marketplace that comes from a `github` or `git` marketplace source follows its `ref` field. That field accepts a branch, a tag, or the full lowercase SHA of a commit on a branch or tag, and it falls back to the repository's default branch. To stop refreshes and auto-updates from moving the marketplace past a commit you have reviewed, follow these steps.

1. **Update Claude Code on every machine.** A SHA in `ref` needs v2.1.324 or later, and earlier versions can't load a marketplace pinned this way.

2. **Check the marketplace's name.** Claude Code refuses a SHA for a marketplace that has a reserved name, such as `claude-plugins-official`.

3. **Put the commit's full SHA in `ref`, in lowercase.**

```json
{ "source": "github", "repo": "acme-corp/plugins", "ref": "a1b2c3d4e5f6a7b8c9d0e1f2a3b4c5d6e7f8a9b0" }
```

4. **Confirm where the marketplace file lives.** The source above has no `path`, so Claude Code expects the file at `.claude-plugin/marketplace.json` inside the repository. If the file is somewhere else, set `path` to its location within the repository.

5. **Pin plugin entries that fetch from elsewhere.** Each entry in `marketplace.json` has a plugin source that says where the plugin comes from. An entry with its own remote source can still update while the marketplace is pinned. Pin such an entry separately, for example by setting `sha` on a `github`, `url`, or `git-subdir` plugin source.